**`denyWrite` for `/etc` and `/usr/local/bin`**

Claude Code's `sandbox.filesystem.denyWrite` list, which blocks sandboxed commands from writing to the paths it names, can protect system locations. With the following in `settings.json`, sandboxed commands are kept from changing system configuration or installing binaries:

```json
{
  "sandbox": {
    "filesystem": {
      "denyWrite": ["/etc", "/usr/local/bin"]
    }
  }
}
```

Both entries start with a single `/`, which in sandbox filesystem lists means an absolute path from the filesystem root.